**`init failed` in the MCP tunnel setup log**

The setup component of an MCP tunnel in Claude Enterprise logs `init failed`, along with the cause, when it fails. On a Helm install named `mcp-tunnel`, read the log with this command:

```bash
kubectl -n mcp-tunnel logs job/mcp-tunnel-setup
```

On Docker Compose, the log still uses the Helm chart's names. `tunnel.id` means `TUNNEL_ID` in `.env`, `tunnel.domain` means `TUNNEL_DOMAIN` in `.env`, and each key of the `mcp-tunnel` Secret is a file in `data/`.